**Q: Each artifact in a Compliance API chat message has two IDs. Which one do I use to download it?**

Use `version_id`. In the Claude Compliance API's Get chat messages response, a message's `artifacts` array lists the versioned documents that the assistant generated or updated in that message, and the field can be null. Each entry has an `id` (such as `claude_artifact_abc123`), an `artifact_type` (a MIME-like type such as `application/vnd.ant.code`), a `title` and a `version_id` (such as `claude_artifact_version_abc123`). Both `artifact_type` and `title` can be null.

The content endpoint takes the version ID in its path:

```
GET /v1/compliance/apps/artifacts/{artifact_version_id}/content
```

With the example entry above, that is:

```
GET /v1/compliance/apps/artifacts/claude_artifact_version_abc123/content
```